**`add_user_message` and `add_assistant_message`**

`add_user_message(messages, text)` and `add_assistant_message(messages, text)` are Python helper functions you can write to manage a conversation with Claude on Amazon Bedrock. Each one builds a message dictionary around `text` and appends it to the `messages` list. The only difference in the structure they build is the role, "user" for the first and "assistant" for the second.

```python
def add_user_message(messages, text):
    user_message = {
        "role": "user",
        "content": [
            {"text": text}
        ]
    }
    messages.append(user_message)

def add_assistant_message(messages, text):
    assistant_message = {
        "role": "assistant",
        "content": [
            {"text": text}
        ]
    }
    messages.append(assistant_message)
```